`/ultrareview` is a review command in Claude Code, Anthropic's agentic coding tool, and it can upload a local git checkout. Version 2.1.285 changed how that upload treats symbolic refs, which are git refs that point to another ref. On macOS and Linux the upload now leaves symbolic refs out. If the checkout's current branch is itself a symbolic ref, the command refuses the checkout and explains why.